**Cutting the wait that people actually see**

Delay in a Claude API application can be attacked in two ways without touching what the model is able to do: reduce the wait itself, or reduce how much of it anyone sees. A chat product whose users stare at an empty screen could benefit from either. The levers with this goal are prompt caching, streaming and thinking display, known together as request and display settings. Confirm each one on an eval, a test of results on the workload, before keeping it.